The dossier template of binder-gauntlet, Anthropic's skill for designing and checking de novo miniprotein binders, organizes its markdown report into ten sections numbered from 0 to 9. In order, they are 0 Summary, 1 Binding evidence beyond the objective, 2 Function, 3 Specificity and species cross-reactivity, 4 Robustness, 5 Native context, 6 Developability, 7 Interface metrics, 8 Candidates set aside, and 9 Not checked, and why.